A TypeScript project that passes its Claude API system prompt as a simple string can adopt prompt caching while leaving that string as it is. Adding `cache_control` next to it, at the top level of the `client.messages.create` arguments, is the only edit. The feature this enables is automatic caching, which caches the last cacheable block in the request.

```typescript
await client.messages.create({
  model: "claude-opus-5-6",
  max_tokens: 16000,
  system: "You are an expert on this large document...", // still a string
  cache_control: { type: "ephemeral" }, // added
  messages: [{ role: "user", content: "Summarize the key points" }],
});
```